**Writing my own resume loop: when does it stop?**

*We call the Claude API over raw HTTP, so no SDK helper. What should the loop for Resumable Messages do on each pass, and what's the exit condition?*

Each pass repeats the original request with two additions: the complete blocks received so far, placed in an assistant message, and the latest resumption token, placed in `resumption`. Keep the beta header `resumption-2026-10-08` on it, since it's the same request. If that request pauses again, add its new complete blocks and send its new token on the next pass. The turn is finished when `stop_reason` is `end_turn`. Also handle a response that stops with no token, because then there is nothing to resume with. Resumable Messages are in beta.